`client.organization.service_accounts.list()` makes a minimal test of access to the Workload Identity Federation (WIF) endpoints of Anthropic's Admin API from Python. The client takes no constructor arguments. The SDK sends the `org:admin` access token found in `ANTHROPIC_AUTH_TOKEN`, or, in an automated workload, performs the federation exchange on its own. Leave `ANTHROPIC_API_KEY` unset, since the SDK uses the key instead of the token while that variable is set.

```python
import anthropic

client = anthropic.Anthropic()

for service_account in client.organization.service_accounts.list():
    print(service_account.id, service_account.name)
```